Say a workspace with no earlier bucket is pointed at one at 14:00, and the first new object lands at 14:07. Wait until 14:17, ten minutes past that arrival. The first object usually appears within 10 minutes, but a longer delay is possible, and the same timing holds for newly created workspaces. This is the startup period of customer-owned storage, the part of Enterprise Frontier Safeguards (EFS, in beta) that keeps Sealed Safety Data (encrypted prompts, responses, and reasoning) in your own cloud account.